**I've built comps by hand for years, so I'm curious what the `/comps` command in Anthropic's financial-services repo collects and where it prefers to get the data.**

For data, the `/comps` command in anthropics/financial-services tells Claude to prioritize MCP sources if they are available. The preference is conditional on that availability.

The metrics fall into two standard groups. Operating metrics are Revenue, Growth, Gross Margin, EBITDA and EBITDA Margin. Valuation metrics are Market Cap, Enterprise Value (EV), EV/Revenue, EV/EBITDA and P/E. On top of those, the command calls for additional metrics based on the industry of the companies being compared, and it gives Rule of 40 for SaaS as an example.